**`anthropic-version` and `anthropic-beta` headers on Archive Session Thread (Amazon Bedrock)**

`anthropic-version` and `anthropic-beta` are the two optional headers of Archive Session Thread, the beta Claude Managed Agents endpoint on Amazon Bedrock that archives one thread of a session. `anthropic-version` takes a string, while `anthropic-beta` takes an array of beta names. Anthropic's example curl request for this endpoint sets them as follows:

```bash
-H 'anthropic-version: 2026-10-21' \
-H 'anthropic-beta: managed-agents-2026-04-01'
```